A user should see exactly what is about to happen before on-chain data collection starts in Tres Finance. For that reason a plain-text summary comes first, listing the org, whether the mode is full data or balances only, and which wallets are covered, followed by the question "Shall I run it now?" A reply like `go ahead`, `yes` or `confirm` lets the run proceed. Anything else means "not yet", and Claude is to ask what should change. This confirmation step belongs to `tres-data-collection-commit`, the TRES Finance plugin skill for Claude Code that triggers these collection runs, called commits.